**Glossary for Claude Models on Google Cloud (Anthropic managed)**

*The platform.* This is the Claude API as operated by Anthropic, reached through a Google Cloud project with Google credentials and IAM access control. Code written for it behaves as Claude API code does unless the platform documents a difference. Vertex AI is a separate offering that Google runs. Its feature limits do not apply here, and its client, `AnthropicVertex`, is the wrong one. Python code uses the beta client `AnthropicGoogleCloud`.

*`roles/claude.user`.* The identity that makes API calls needs this IAM role on the project.

*`roles/claude.admin`.* Organization-level routes, meaning paths that begin with `/v1/organizations/`, require this role. It is also the one predefined role able to open the Claude Console, which `roles/claude.user` and `roles/claude.viewer` cannot do.

*Claude Console.* Administrators enter it from the Google Cloud console. Workspace IDs, which start with `wrkspc_`, are listed under Settings > Workspaces, so a developer without Console access asks someone who has it. For a task that the Console and the API or the `ant` CLI can both perform, the API or `ant` is the recommended route.

*Admin API.* Most of it is not offered on this platform.

*Location.* The client setting `ANTHROPIC_GOOGLE_CLOUD_LOCATION` defaults to `global` and stays there. Nothing corresponds to the regional or multi-region endpoints of Vertex AI.

*`inference_geo`.* Setting this request field to `"us"` gives US-only inference. It has to be present on each request, and it carries the 1.1x price multiplier that the Claude API also applies.